**Q: I'm new to this and torn. One of my servers reads files from people's laptops, and the other only calls a cloud API. Should I bundle both as local installs?**

A: Bundle only the first. MCPB packages a local MCP server with its runtime, and the build-mcpb skill in Anthropic's mcp-server-dev plugin advises using it when the server must run on the user's machine: reading local files, driving a desktop app, talking to localhost services or calling OS-level APIs. Your file reader fits.

For a server that only hits cloud APIs, the skill says you almost certainly want a remote HTTP server, which the build-mcp-server skill covers. In its words, "Don't pay the MCPB packaging tax for something that could be a URL."